**Artifact watching and Markdown artifacts in Claude Code 2.1.271**

Artifact watching lets a Claude Code session follow published artifacts for republishes made elsewhere. Version 2.1.271, released September 14, 2026, raised the number a session could watch at once from 5 to 10. The release also changed Markdown files published as artifacts: they rendered as styled document pages, with a title header, document typography and syntax-highlighted code.